A reviewer at an online furniture retailer asks what privileges the containers will have before she lets an engineer connect the order system to claude.ai. The engineer was going to list settings container by container.

One block covers them all. The reference `docker-compose.yaml` for an MCP tunnel in Claude Enterprise defines three services: `setup`, `mcp-proxy` and `tunnel-client`. Each pulls in the same hardening settings through `<<: *hardening`:

```yaml
x-hardening: &hardening
  user: "65532:65532"
  read_only: true
  security_opt:
    - no-new-privileges:true
  cap_drop:
    - ALL
  logging:
    options:
      max-size: "10m"
      max-file: "3"
```

All three containers run as user and group `65532`, are marked read-only, have `no-new-privileges:true` set and drop all capabilities. Their logging options are a `max-size` of `"10m"` and a `max-file` of `"3"`. The engineer can show the reviewer this block and the three references to it.